Aura Flow is the part of Rillet, an agentic ERP listed on Claude Marketplace, to which recurring accounting work can be delegated. A user describes an accounting process in plain English, and Aura Flow executes that process on schedule. According to Rillet's listing, every step of the execution is logged.